**What Claude has loaded about `docx` at startup**

Take Anthropic's Word Skill, `docx`, one of the Agent Skills offered in the Claude API. When Claude starts up, it has the Skill's name and its description, and it has not yet read the complete instructions. Those two pieces are enough for Claude to tell that the Skill exists. A developer sees the same name-and-description metadata by listing Skills with the Skills API. This metadata-only stage is the first level of progressive disclosure.